**Working with plugin versions from Rust**

A new version of an organization plugin is made with `POST /v1/organizations/plugins/{plugin_id}/versions`, which returns `PluginVersion`. A `GET` on that path lists versions as `Page<PluginVersion>`, and `GET /v1/organizations/plugins/{plugin_id}/versions/{version}` reads a single `PluginVersion`. Anthropic's Rust SDK exposes these as `create(VersionCreateParams)`, `list(VersionListParams)` and `retrieve(VersionRetrieveParams)` on `client.organization().plugins().versions()`. Editing or deleting a version is not possible through that resource, because it offers neither method.

```rust
// params: VersionCreateParams
client.organization().plugins().versions().create(params).await
```